# Troubleshooting: Claude for Desktop shows no MCP elements

**Symptom.** You built a Model Context Protocol (MCP) server, for example the Kotlin weather server, but Claude for Desktop displays nothing related to MCP.

**Background.** The MCP UI elements appear only once at least one server is properly configured, so the configuration is the place to start.

**Are you editing the right file?** Claude for Desktop takes its MCP servers from `claude_desktop_config.json`, and the location depends on the operating system. If the file does not exist, you have to create it.

| System | Path |
|---|---|
| Windows | `$env:AppData\Claude\claude_desktop_config.json` |
| macOS | `~/Library/Application Support/Claude/claude_desktop_config.json` |
| Linux | `~/.config/Claude/claude_desktop_config.json` |

With VS Code on macOS, the space in the path needs escaping:

```bash
code ~/Library/Application\ Support/Claude/claude_desktop_config.json
```

**Is the entry in the right place?** Servers belong under the `mcpServers` key. Each one sits under its own name and has a `command` and `args`, which together tell the app how to launch it. Check the file's syntax as well. A Windows entry for the Kotlin server doubles every backslash:

```json
{
  "mcpServers": {
    "weather": {
      "command": "java",
      "args": [
        "-jar",
        "C:\\PATH\\TO\\PARENT\\FOLDER\\weather\\build\\libs\\weather-all.jar"
      ]
    }
  }
}
```

**Did you save and restart?** Adding a server ends with saving the file and restarting Claude for Desktop.

**Is the app current?** Update it to the latest version, which is available at https://claude.ai/download.

**What do the logs say?** On macOS, `~/Library/Logs/Claude/mcp.log` records MCP connections and connection failures. The Linux log directory is `~/.config/Claude/logs/`.